The on-call guide for a bike-sharing operator's data pipeline has an empty entry titled "too many calls to Claude", and the developer filling it in wants to show what the failure looks like.

For Claude Platform's Compliance API, more than 600 requests to `/v1/compliance/*` in a 1-minute window, counted across all keys sharing the budget, produces HTTP 429:

```http
HTTP/1.1 429 Too Many Requests
retry-after: 25
anthropic-ratelimit-requests-limit: 600
anthropic-ratelimit-requests-remaining: 0
```

```json
{
  "error": {
    "type": "rate_limit_error",
    "message": "Compliance API rate limit of 600 requests per minute per parent organization has been exceeded. Retry after the time indicated by the retry-after header. Quote the request-id response header when contacting Anthropic support."
  }
}
```

The message can be copied into the guide, but alert rules should match on status 429 and `error.type` `rate_limit_error`, since messages might be reworded over time. The pipeline should log the `request-id` response header, because the message asks for it when contacting Anthropic support.